# Worked Example: Spanish and Yoruba in One Claude Tutoring App

A developer is building a tutoring app for Spanish and Yoruba speakers and is considering Claude Haiku 5.5 and Claude Sonnet 5.6.

**Step 1: check eligibility.** Neither candidate drops out, because multilingual support is available on all Claude models.

**Step 2: read the benchmark correctly.** Global-MMLU extends the MMLU test set to 42 languages. Each zero-shot score below is a percentage of the same model's English score, measured with adaptive thinking at the `max` effort level.

| Language | Claude Sonnet 5.6 | Claude Haiku 5.5 |
| --- | --- | --- |
| Spanish | 99.2% | 98.1% |
| Yoruba | 95.0% | 87.0% |

These numbers compare languages within one model and do not rank models. Claude Haiku 5.5 falls 11.1 points from Spanish to Yoruba, and Claude Sonnet 5.6 falls 4.2 points. Both gaps exceed measurement noise, which covers differences of less than about 1 percentage point. Yoruba therefore needs closer attention than Spanish with either model.

**Step 3: measure the real task.** The developer defines success criteria, for example that an explanation is correct and written entirely in the student's language. General evaluation methods then apply to each supported language, so Spanish and Yoruba each get their own test set and their own result.

**Step 4: weigh the tiers.** With per-language results in hand, the developer compares the model tiers on three things: multilingual quality, cost and latency. If both models meet the criteria in both languages, cost and latency decide. If only one meets the Yoruba criteria, the developer weighs that quality difference against the model's cost and response time.